The plan for a CAD review agent on Claude Opus 5.5 looks tidy on paper. Once the conversation reaches a token threshold and is compacted, so the full history is no longer carried forward, the agent loads the `tools` list for its next phase. The designer treats that moment as a clean slate.

Anthropic's testing shows it isn't one. On Claude Opus 5.5 and Claude Fable 5.2, requests that edited the system prompt or `tools` and sent earlier thinking blocks back received a 400 error. The error came even when the request was the first after a compaction at a token threshold. Compaction does not clear the prefix check.

The agent should keep its system prompt and `tools` unchanged and deliver updates in `messages`, where the platform supports it. For tools, that means the beta feature to add, remove, or turn off tools.